**Reviewing an inherited prompt for unstated wishes**

Read a prompt carried over from an older Claude model and ask what it leaves to guesswork. If the author pictured a sliding menu or an animated transition but never wrote that down, add it, because animations and interactive elements should be requested in plain words when they are wanted. Do the same for the rest of the output by spelling out precisely what should appear. These edits are the specificity and explicit-request steps for migrating to current Claude models such as Claude 4.6 and later.